**Reference: how the ai-governance-legal interview reads seed documents**

In Anthropic's claude-for-legal repository, the cold-start-interview skill of the ai-governance-legal plugin asks a company for "seed documents," its existing AI governance materials. The skill gives Claude a separate reading instruction for four of them, and three of those four supply a particular skill elsewhere in the plugin.

| Document | What Claude is told to extract | Where it goes |
|---|---|---|
| AI or acceptable use policy | Every commitment and prohibition | /policy-monitor drift detection |
| Prior AI impact assessment | The structure: section headings, depth of analysis, format of risk statements, what mitigation looks like | The /aia-generation template |
| Vendor AI agreements | Each vendor's data use terms, liability positions, auditability commitments and AI-specific provisions | The starting playbook for /vendor-ai-review |
| Model inventory | Every AI system in production | The backlog of missing assessments |

Some of these readings come with a reason or a further step. The policy's commitments and prohibitions are extracted in full because they bind every impact assessment and vendor review, and because the impact assessment skill needs to check new use cases against stated policy. The structure taken from the earlier assessment becomes the default output format for the aia-generation skill.

Two of the readings are comparisons that produce gaps. With vendor agreements, Claude compares the signed terms with what the company said it requires and flags the differences. With the model inventory, Claude cross-references each production system against whether an impact assessment was done for it, and the systems that lack one form the backlog.